Someone widened access to a Claude plugin on Tuesday, yet a mining company's "recently changed" feed showed nothing. The feed sorts plugins by their last-modified time.

In the Claude Enterprise Plugins API, `updated_at` tracks only some events. It moves when the served version (the one members receive) changes, when the plugin becomes pinned, and normally when a new version is stored. Pinning shows in `served_version_pinned`, which is `false` until then and `true` from then on.

Installation settings, shares, and a change to `content_scan` alone leave `updated_at` untouched, which explains Tuesday. A waiting version moves it on becoming the served version, and not necessarily on being stored; comparing `latest_version_id` with the last run's value catches that case. To report access changes on an organization-owned plugin, the feed reads `GET /v1/organizations/plugins/{plugin_id}/installation_settings`.